Two engineers on a pharmacy stock-lookup assistant, built on the Claude API, disagree about a speed tweak. One tested it first and saw a gain. The other tested it after several other tweaks were already on and saw nothing.

A measured latency search avoids this dispute. It is a staged way to weigh many speed changes on an eval, and it assumes an eval that covers the workload and an approved measuring budget. Caching is measured first, and model, effort and thinking are then swept together. After the sweep, every other change in the plan gets one measurement against the baseline, meaning the current setup. The changes kept so far are not the comparison point, so the order of testing doesn't decide the verdicts. Each change receives a status (kept, can't tell or dropped) and a one-line reason. Sets of changes are tried together only in the next stage.